The IT director at a logistics firm must decide who gets access to a coding assistant, and his first instinct is to limit it to engineers. Epic, the healthcare technology company behind MyChart, offers a contrary data point. According to Anthropic's customer Q&A with Epic, over half of Epic's Claude Code usage came from non-developers.

Seth Hain, Epic's SVP of R&D, explained why he thought that mattered: "The folks on the ground have the best ideas, so it’s really important for them to have the opportunity to openly explore how AI works." He said some of the most exciting things he had seen were non-developers taking tools like Claude Code and applying them to their own workflows. His example was a pharmacist at Epic who produced a full prototype of MyChart functionality he wanted.